The `anthropic-beta: max-tokens-3-5-sonnet-2024-07-15` header was new in the Claude API on July 15, 2024. Sending it let Claude Sonnet 3.5 generate outputs up to 8,192 tokens in length:

```
anthropic-beta: max-tokens-3-5-sonnet-2024-07-15
```

The capability was in beta at that point. It stayed in beta until August 19, 2024, when the header stopped being required.